Seeing a `TypeError` while reading a Claude stream in TypeScript can mean that the connection dropped: with `stream: true`, the runtime's own error is what surfaces. The same drop under `client.messages.stream()` arrives as `AnthropicError`. Trouble that strikes earlier, when no response has come back, has its own SDK classes. If the SDK stopped waiting, it throws `APIConnectionTimeoutError`, and `APIConnectionError` catches that timeout along with every other connection failure before a response.